Server-generated task IDs were the alternative that the Model Context Protocol (MCP) proposal SEP-1686, created 2025-10-20, decided against. A task ID is the handle used to query a task's state and results. When the server assigns it, a timeout or connection failure leaves the client uncertain: it cannot tell whether the task was created, and any retry risks producing a duplicate task. SEP-1686 therefore had clients generate the IDs. The proposal is kept as a historical record of the experimental tasks feature in the `2025-11-25` specification and does not reflect later protocol changes.